**`--plugin-dir` directories are protected paths**

A directory passed to Claude Code through `--plugin-dir`, as in `claude --plugin-dir ./first-mod`, counts as a protected path. The consequence shows up when Claude edits a mod stored there; a mod is a plugin whose hooks module reacts to Claude Code events, for use with v2.1.287 or later. In the `default` permission mode and in the `acceptEdits` permission mode, Claude Code asks you to approve every edit that Claude makes to the mod's files in that directory.